Having finished a tutorial notebook, a graduate student wants to reuse its agent code in a plain Python script instead of copying cells. She is unsure how Python is supposed to find those folders.

In the Claude Agent SDK cookbook, part of Anthropic's claude-cookbooks repository, the foundations recipes come with companion code in directories such as `research_agent/`, `chief_of_staff_agent/` and `observability_agent/`. To use that code outside the notebooks, she runs Python from the `claude_agent_sdk/` directory, so that the companion packages resolve as imports. Starting from the folder that contains the clone, she gets there with:

```
cd claude-cookbooks/claude_agent_sdk
```

This step is marked optional in the setup instructions. It matters only for people like her who want the companion agent modules outside the notebooks; someone working purely inside the notebooks can leave it out.